Dr. Okafor leads a lab that runs CRISPR screens and gene expression studies. Before his students start typing requests to Claude about their single cell data, he wants to know where those requests end up and whether his kinds of experiments are covered. The 10x Genomics extension for Claude, a desktop extension in the Claude Desktop App, works by translating conversational requests into actions on the 10x Cloud Analysis platform. When a student asks Claude to launch a pipeline, the extension turns that sentence into the matching action on that platform. It streamlines workflows for three kinds of analyses: gene expression, cell multiplexing and CRISPR screening. Both of the lab's study types are on that list. Each student authenticates with a 10x Cloud Analysis account during installation.